An industry analyst is writing a report on how large firms replace decades-old software. He needs an example of a vendor naming a specific tool, and the models behind it, as a turning point for this work.

Anthropic's Code Modernization Playbook supplies one. It called the emergence of tools like Claude Code, an agentic coding tool, "a paradigm shift in how organizations approach legacy system transformation." The playbook described Claude Code as leveraging advanced coding models like Sonnet 4 and Opus 4.1. In citing it, the analyst would attribute the paradigm-shift claim to Anthropic's playbook and note that Sonnet 4 and Opus 4.1 were the models it gave as examples. The phrase "tools like Claude Code" also shows that the claim concerned a class of tools, with Claude Code as the named case.